**Q: So I'm building a little meal plan generator on Claude, and it takes someone's height, weight, goal and food restrictions. What's a tidy way to drop those into the prompt?**

Collect them inside one pair of XML tags with a descriptive name:

```
<athlete_information>
- Height: {prompt_inputs["height"]}
- Weight: {prompt_inputs["weight"]}
- Goal: {prompt_inputs["goal"]}
- Dietary restrictions: {prompt_inputs["restrictions"]}
</athlete_information>
```

In this template, `prompt_inputs` holds the athlete's values, and each placeholder in braces is replaced with the matching value when the prompt is built. The surrounding `<athlete_information>` tags make it clear to Claude that the block is external input about the athlete, and that it should inform the meal plan Claude generates.